**Before and after: simplifying a multiagent dashboard on Claude Managed Agents**

A team ran a dashboard that launched Claude Managed Agents sessions, showed subagent progress and tracked the state of environments and memory stores. Three changes released on July 22, 2026 let them delete code.

**Launching work**

*Before:* the backend created a session, then made a second request to send the first events.

*After:* the backend passes `initial_events` on `POST /v1/sessions`. The list holds up to 50 events of type `user.message` or `user.define_outcome`. Only a non-empty list starts the agent loop in the same call, so the launcher checks that the list has an entry, and that it has no more than 50.

**Showing subagent output**

*Before:* event deltas, which preview text as the model generates it, were available on the session-level stream.

*After:* each subagent panel opens its own thread stream with the same `event_deltas[]` query parameter:

```
GET /v1/sessions/{session_id}/threads/{thread_id}/stream
```

A connection previews only the thread it is reading. A view with three live subagent panels therefore holds three connections, one per `thread_id`.

**Tracking infrastructure state**

*Before:* a timer polled environments and memory stores to spot lifecycle changes.

*After:* webhooks deliver them. The release added four `environment.*` event types and three `memory_store.*` event types, so the timer was removed and a webhook handler now updates the dashboard.

The two notification mechanisms cover separate needs. Thread streams with `event_deltas[]` carry a subagent's text in progress, while the seven new webhook event types report on the lifecycle of environments and memory stores.